# How to install Claude for iOS on an iPhone or iPad

Claude for iOS is Anthropic's Claude app for Apple mobile devices, and it is distributed through the App Store. Before starting, check the operating system version on the device. The app supports iOS version 18.0 and above, and it supports iPadOS 18.0 and above.

There are two ways to reach the app's listing in the App Store.

**Option 1: search for it**

1. Open the App Store on the iOS device.
2. Search for "Claude by Anthropic".
3. Open the app listing from the results.
4. Select "Get" to start the download.

**Option 2: open the listing directly**

1. Go to https://apps.apple.com/us/app/claude/id6473753684, which is the App Store listing for Claude for iOS.
2. Select "Get" on that listing to start the download.

Both options lead to the same listing and finish with the same "Get" button, so the direct link simply replaces the search step. A person who prefers typing can use the search phrase "Claude by Anthropic", and a person who already has the link can skip the search.

For example, someone with an iPad running iPadOS 18.0 meets the minimum version and can follow either option. Someone with an iPhone on a version of iOS earlier than 18.0 is below the supported range for Claude for iOS.